**Verified findings or adjustable depth**

When you want many reviewer agents exploring a change in parallel, with every finding independently verified before it's reported, Claude Code provides that through ultrareview, a research preview cloud review invoked as `/code-review ultra`. If you'd rather control how thorough a local review is yourself, use the command whose depth scales with an effort argument, which is plain `/code-review` running in your session.